**Q: I'm curious how a life sciences firm has used Claude, given how regulated that field is. Has Anthropic published an example?**

It has. Anthropic's Claude enterprise solutions page features a large European life sciences company using Claude Code, and reported that its clinical study documentation went from 10 weeks to 10 minutes, a figure the page labelled 1000x. The company described its position this way: "In a highly regulated industry, we can't just throw our data and information into a large language model and hope for the best." It said its conversations with Anthropic guided the ways it can securely use Claude for planning, for strategic tasks and for code generation.